`meta-campaign-build` takes a short brief and plans a complete Meta (Facebook and Instagram) campaign from it. The plan sets out the objective, the optimisation event, the budget and bid strategy, ad sets with their audiences and placements, and ads with copy. This skill belongs to Meta Ads Skills by PaidSync.ai, a plugin listed on the Claude marketplace.